**That "one twelfth of the cost" result for uploading a CSV to Claude: wasn't it just prompt caching helping one side?**

No, prompt caching was off for both approaches. Anthropic took a public CSV of 1,862 rows and asked 25 aggregate questions about it: sums, filtered counts, group-bys and a date filter. Reference answers were computed with pandas. In one setup the table was pasted into the prompt, where it added about 91,000 input tokens to every request. In the other it was uploaded with the Files API and queried through code execution. On Claude Sonnet 5, the upload run cost about a twelfth as much as the pasted one, and Claude Opus 5 showed the same pattern.